Claude Sonnet 5.6 is the Claude Platform model for everyday tasks, and requests select it with the model ID `claude-sonnet-5-6`. Among the current Claude models, Anthropic describes it as the best combination of speed and intelligence. Input costs $2 per MTok and output costs $10 per MTok, where one MTok is a million tokens.